**One line, two arguments: webhook verification in the Anthropic Rust SDK**

Claude Managed Agents can report events to your server as webhook deliveries, which are HTTP requests that your application receives. The Rust SDK handles an incoming delivery with a single method in its beta namespace:

```rust
let event = client.beta().webhooks().verify(&body, &headers)?;
```

The first argument is the body of the request in its raw form, as it arrived. A web framework that parses JSON for you and hands over a typed value has moved past that form, so the handler has to obtain the unparsed body and give that to `verify`. A body that was decoded and then serialized again is not the raw body. The second argument is the set of request headers.

With those two inputs the method makes two checks: one on the delivery's signature and one on its timestamp. The `?` passes any error up to the caller, so the code after this line runs only when verification succeeded.

The return value is the webhook event, already parsed. Verification and parsing are therefore the same step, and a handler has no reason to deserialize the body on its own.

No secret appears among the arguments, although the check depends on one. The secret comes from the environment: `Client::from_env()` reads it from the variable `ANTHROPIC_WEBHOOK_SIGNING_KEY` when it builds the client. Set that variable in the process that receives the webhooks, construct `client` with `Client::from_env()`, and the handler never has to pass the key itself.

Managed Agents methods sit under `client.beta()` and add their beta header themselves. Among the clients for cloud platforms, only `platforms::aws` and `platforms::google_cloud` offer them.